**Q: Could an MCP feature I depend on get deprecated while its successor is still unreleased?**

No. SEP-2596 (Final, created 2026-04-17), the Model Context Protocol's feature lifecycle policy, ties the two together. When a deprecation SEP's migration path names a replacement feature, that replacement MUST be Active in the specification revision where the deprecation takes effect. Active means part of the Current revision with no planned removal. As long as the documented replacement exists only in `draft`, the old feature is not deprecated under the policy.

The replacement does not have to ship earlier, though: it and the deprecation MAY land in the same revision. The rule concerns migration paths that name a replacement; a deprecation SEP can instead state explicitly that no migration path is required.